**The Agent Proxy's cloud identity**

The cloud identity of a self-hosted Agent Proxy is the identity of the machine or pod it runs on, on AWS or Google Cloud. The proxy can sign requests or get tokens as that identity for Claude Code sessions. When it signs a request with its AWS identity, or adds a token from its Google Cloud identity, the request gains that identity's permissions. Grant the identity only the access that your sessions need.